Every time a retired engineer opens his train-set wiring manual, the PDF asks for the password he put on it years ago. He still remembers it and wants a copy that simply opens. The command-line tool qpdf can remove password protection, but doing so requires the password. The pattern is:

```bash
qpdf --password=<password> --decrypt encrypted.pdf decrypted.pdf
```

He supplies the password through `--password=`, adds `--decrypt`, names the protected file and then names the unprotected copy to write. The pdf skill's REFERENCE.md in Anthropic's anthropics/skills repository shows the command with a sample password, under the comment "Remove password protection (requires password)":

```bash
qpdf --password=secret123 --decrypt encrypted.pdf decrypted.pdf
```

Here `secret123` stands in for the real password. Had he forgotten his, this command would not be a way around the protection.